**Who wins when both Terraform and an agent write to the same memory document?**

Terraform can. Agents in Claude Managed Agents edit memory documents during their sessions, and the Anthropic Terraform provider represents such a document as an `anthropic_beta_memory` resource. If your configuration manages that document's `content` too, an apply can overwrite whatever the agent has written since.

Decide who owns each document. For the ones that belong to agents, tell Terraform to ignore changes to the content:

```hcl
resource "anthropic_beta_memory" "findings" {
  # other arguments omitted

  lifecycle {
    ignore_changes = [content]
  }
}
```

Add the `lifecycle` block to the `anthropic_beta_memory` resource of every agent-owned document.